Who should be allowed to shut down the security review screen? A veterinary-clinic booking startup is settling that question, because its internal dashboard reads the same results through the Compliance API.

For the claude.ai Security posture page, the list is fixed. An **Owner**, a **Primary owner**, or a member whose custom role has **Owner access** can turn the page off and on. The **Can manage** and **Can view** settings in a custom role's **Security posture** row do not include that ability, so reviewers given either setting cannot switch it off.

The startup's dashboard depends on this switch. After the page is turned off, the Compliance API's Security posture endpoint returns 404 for the organization, and it keeps doing so until the page is turned on. Anyone holding one of the three qualifying roles should warn the dashboard's maintainers before using it.